Cleaning up after an intrusion, a podcast network's engineer worries that a scheduled task or a deployment tool will quietly bring the old software back. For a compromised MCP tunnel in Claude Enterprise, whatever can still run is handled before the stored credentials are deleted, and the action depends on how the tunnel stack was deployed:

- **Docker Compose:** remove the daily renewal, unless the directory will be reused.
- **Argo CD:** delete the Application if it won't be reused, because automated sync brings the Deployment back.
- **`kubectl apply`:** delete the resources in this install's manifests from the cluster.

One case settles the reuse question in advance. When the tunnel's banner said "This is a beta tunnel," its Helm values and Docker Compose directory are not reused, so on Docker Compose the daily renewal has to go.